**Our only model switching is a retry on another model when a request gets refused. Surely that's too minor to matter for adopting Claude Fable 5.2?**

It still counts. A fallback that retries on a different model moves the conversation between models just as a router does, and both need their own review in this migration. Thinking blocks from Claude Fable 5.2, which carry its reasoning, are unreadable to most models.

List each switch your application can make to or from `claude-fable-5-2`, including the retry you trigger on `stop_reason: "refusal"`. For each pair, confirm whether the switch keeps the reasoning or loses it. Don't count on an exception to tell you: a switch from Claude Fable 5.2 back to Claude Fable 5.1 drops the thinking blocks without returning an error.